Claude Managed Agents uses the beta header `managed-agents-2026-04-01` and is offered in beta on the Claude API, Amazon Bedrock and Claude Platform on AWS. The feature is not eligible for ZDR (zero data retention), with one exception: self-hosted Managed Agents under Legacy ZDR. Sessions are stateful resources, and their transcripts persist until you delete them.